**Q: We're on Slack Enterprise Grid. When Terraform tells me a Claude Tag setting comes from `slack_grid_channel`, how do I work out which channel and workspace it means?**

Look inside that level's nested `slack` block. In the Anthropic Terraform provider's `anthropic_beta_claude_tag_slack_workspace` data source, `slack_grid_channel` is one of the settings levels under `sources.enabled` and `sources.environment_id`, the members that say where those two values come from. Its `slack` block holds Slack's own identifiers for the channel under that other workspace, as two read-only strings:

- `channel_id` is Slack's identifier for the channel, starting with `C` or `G`, such as `C0456EFGH`.
- `workspace_id` is Slack's identifier for the workspace the channel is in, starting with `T`, such as `T0123ABCD`.

An example path is `sources.enabled.slack_grid_channel.slack.channel_id`.